An engineer on a crop-disease advice service for farmers exported a fresh admin token, yet his `ant` CLI calls behave as if the token weren't there. He checks the shell and finds two credentials set: `ANTHROPIC_API_KEY` and `ANTHROPIC_AUTH_TOKEN`.

The key takes precedence. While `ANTHROPIC_API_KEY` is set, the Claude SDK and the `ant` CLI use the key and not the token. Clearing the key fixes it:

```bash
unset ANTHROPIC_API_KEY
export ANTHROPIC_AUTH_TOKEN=$(ant auth print-credentials \
  --profile admin --access-token)
```

From then on, the SDK and the CLI in this shell send the exported token on every call, whichever profile (stored sign-in) is active. Running `ant profile activate default` therefore doesn't stop this shell from sending the admin token. To stop it, he closes the shell, or unsets `ANTHROPIC_AUTH_TOKEN` and sets the key again if he uses one.